A team building firmware for e-scooters follows the usual advice in its transcript exporter: branch on status code and `error.type`, never on wording. All of its 503s now land in one branch, though some clear in seconds and others last for days.

The Compliance API's local session endpoints, which cover sessions that run on users' machines, are one of the few exceptions to that advice. Four conditions share 503 and `overloaded_error`, so only the message text separates them. In Python:

```python
msg = body["error"]["message"]
if "index is temporarily unavailable" in msg:
    kind = "index"
elif "Captured content" in msg:
    kind = "content"
elif "retention overrides" in msg:
    kind = "retention"
elif "tags of one or more sessions" in msg:
    kind = "tags"
```

These mean an unavailable local-sessions index, unavailable transcript content, retention overrides that cannot be evaluated, and unreadable session tags. Messages might be reworded over time, so keep a fallback branch.